A 400 error comes back from the Claude API when a request to a current Claude model has an assistant message as its last message. The legacy model Claude Haiku 4.5 is the single exception: it accepts that request shape and continues the assistant text it was given. Ending the conversation with an assistant turn for Claude to pick up is known as assistant-message prefill, so code that depends on prefill works on `claude-haiku-4-5` and fails on Claude Opus 5.5, Claude Sonnet 5.5, Claude Fable 5.1 and Claude Haiku 5.5.